The `list()` method on `client.beta.organization.apps.project_tag_keys` in the Python SDK returns the active tag keys of a Claude Enterprise organization, with the newest first. A tag key is a category, such as `cost_code`, in the project tags beta. This sample reads the Admin API key from the `ANTHROPIC_API_KEY` environment variable and prints each tag key's name and ID:

```python
client = anthropic.Anthropic()

for tag_key in client.beta.organization.apps.project_tag_keys.list():
    print(f"{tag_key.key}: {tag_key.id}")
```